A logistics company builds a dispatch assistant on Microsoft Foundry (hosted on Azure). Dispatchers stay in one conversation for an entire shift, and as the history piles up the developers notice the answers getting worse.

Response quality degrades as a conversation grows. Threshold compaction addresses this by replacing older content with a concise summary once a token threshold is reached. On the Azure-hosted Foundry option it is a beta feature of the Messages API, listed for seven models: Claude Opus 5.5, Claude Opus 5, Claude Opus 4.8, Claude Sonnet 5.6, Claude Sonnet 5.5, Claude Sonnet 5 and Claude Haiku 5.5.

The team confirms that its model is among the seven, then opts in by including a `compact_20260112` edit in `context_management.edits` along with the `compact-2026-01-12` beta header. Summarizing begins at 150,000 input tokens unless the team sets another trigger, which can go no lower than 50,000.